On his first week at a telehealth startup, Yusuf is handed the job of building a Zoom session client for Linux. He has never touched the library and does not know what to read or do first.

For newcomers to the Zoom Video SDK for Linux, the Zoom plugin's video-sdk/linux skill in Anthropic's knowledge-work-plugins repository recommends this order:

1. Read the SDK architecture pattern, the formula Singleton → Delegate → Subscribe, in `concepts/sdk-architecture-pattern.md`.
2. Understand the Linux specifics in `concepts/raw-data-vs-canvas.md`: there is no Canvas API, only raw data.
3. Implement the session join from `examples/session-join-pattern.md`, which has complete working JWT and session join code.
4. Set up the environment, meaning PulseAudio, which is required for audio, and the Qt5 libraries bundled with the SDK.
5. Implement features, choosing from the examples.

Features come last on Yusuf's list, after the join code and the environment setup.